# Troubleshooting: session metrics won't line up with Claude Code runner metrics

This entry applies to Claude Code self-hosted environments, in public beta on Team and Enterprise plans. The runner is the process that executes cloud sessions on your hosts.

**Symptom: session metrics are not on the endpoint you expected.**
Each session lives in its own child process with separate OpenTelemetry metrics, and their location depends on the runner's `--capacity` flag. Above one, the runner rewrites how child metrics are exposed. The default of `--capacity 1` involves no rewrite, so look on port 9464, where the child binds its own Prometheus endpoint as usual.

**Symptom: a PromQL join on `session_id` returns no rows.**
The two sides hold different values. Claude Code metrics on port 9464 put Claude Code's own `session.id` in that label, which matches none of the runner's series. Switch the join to `ccr_session_id`.

**Symptom: the runner's metric has no `ccr_session_id` to join on.**
That is expected for `claude_code_self_hosted_runner_session_idle_seconds`. Create the label with `label_replace`, as in this query for what idle sessions have cost:

```text
sum by (ccr_session_id) (claude_code_cost_usage_total)
and on (ccr_session_id)
label_replace(
  claude_code_self_hosted_runner_session_idle_seconds > 600,
  "ccr_session_id", "cse_$1", "session_id", "session_(.*)"
)
```

The arguments match the runner's `session_id` against `session_(.*)` and write `cse_$1` into the new label.

**Symptom: the Claude Code metrics have no `ccr_session_id`.**
Check the value of `OTEL_METRICS_INCLUDE_SESSION_ID` and make sure it isn't `false`.